**Q: We're planning one MCP tunnel per team on Claude Platform, about a dozen teams. Is there a cap, and does spreading them over workspaces get around it?**

There is a cap, and twelve is over it. An organization can have up to 10 active MCP tunnels (the feature is in research preview). Each tunnel belongs to the workspace selected in the Claude Console when it was created, but the limit of 10 applies to the organization, so using more workspaces doesn't raise it.

When you plan the layout, keep in mind that a tunnel routes traffic to one or more MCP servers in your private network, so you don't need a separate tunnel for each server. Creating and archiving tunnels both require the organization's admin role.